You have left your desk with a Claude Code session still working on your machine, and you want to keep steering it. From claude.ai or the Claude mobile app, you can drive that same in-progress local session yourself instead of starting a new one in the cloud. Claude Code's name for this capability is Remote Control.